For Console Admin API keys on Claude Platform, the moment of creation decides whether the key can call the beta Safety Cases API, the part of the Compliance API that lists, reads, and responds to Safety Cases from Anthropic. Only a key created during the time the API is available to the organization receives access. Older keys are not upgraded later; they never gain it. Keys that belong to a test organization are excluded as well.